Events that carry findings for other agents to learn from, rather than triggering actions, indicate a mismatch in a system built on a message bus, the pattern where agents publish and subscribe through a router. Anthropic describes this symptom in its April 2026 post on multi-agent coordination patterns. When agents use the bus in that way, the post judges that a different design suits the work better: shared state, in which all agents write to and read from one persistent store directly.